**Which settings source controls the cleanup period?**

A project can load user, project and local settings, so it is not always obvious which of them decides a key such as `cleanupPeriodDays`. In the TypeScript Agent SDK, `provenance.cleanupPeriodDays?.source` names the controlling source and `effective.cleanupPeriodDays` holds the merged value. Seeing `undefined` in both places simply means that no settings file defines the key; nothing has failed. Both objects come from the alpha function `resolveSettings()`, whose API may change:

```typescript
const { effective, provenance } = await resolveSettings({
  cwd: "/path/to/project",
  settingSources: ["user", "project", "local"],
});
```